An HTTP 200 from the Claude Messages API does not prove that a web search worked. When the web search tool runs into a problem such as a rate limit, the API reports success at the HTTP level and places the failure in the response body. To detect it, check the shape of `content` in each `web_search_tool_result` block. A list means the search succeeded, and a lone object means it failed:

```json
{"type": "web_search_tool_result_error", "error_code": "max_uses_exceeded"}
```

The failure object's type is `web_search_tool_result_error`.